`reporting-analyst` is included in the ActiveCampaign plugin for Claude. It analyzes campaign performance, automation results, email metrics and engagement trends. According to the plugin's listing in the Claude marketplace, it is meant for use when the user asks how campaigns performed, wants reports, or asks about marketing analytics.